Five seconds is how long a Claude Enterprise organization's AI security server has by default to answer, and the organization can configure a different limit. That limit is the verdict timeout of Inference hooks. Within it the server sends back a short JSON verdict. To reject the request, it returns `deny` and places the user-facing explanation in `deny_reason`. To let inference continue as usual, it returns the following:

```json
{"action": "allow"}
```